**As a screen reader user, I assumed that when Claude Code asks for permission I can only pick one of the choices and nothing more. Is that still so?**

No, that is out of date. Since an update shipped in the week of December 14–18, 2026, Claude Code's screen reader mode lets you attach a note to your answer on a permission prompt. The order matters: first select the option you want, and then press Tab to add the note. Anthropic listed this change among the developer updates in its changelog post dated Dec 19, 2026.